Repeating goals, restating context, spelling out solutions and auditing results were chores that Cursor engineer Nate Schmidt said he no longer had to do in his own workflows. He could hand over a problem, such as a gnarly refactor he had been putting off. In his words, reported by Anthropic in July 2026, there was no need to "bootstrap" the model, because it had a sense of his world and his problem "out-of-the-box." He was describing Claude Fable 5.